"No silent supplement" is a rule in the dsar-response skill of Anthropic's privacy-legal plugin. If the configured legal research tool returns few or no results on a jurisdiction's rights, exemptions or deadlines, Claude is told to report what was found and stop, and not to fill the gap from web search or model knowledge without asking. It offers four options: broaden the search query, try a different research tool, search the web with results tagged `[web search — verify]`, or flag as unverified and stop. A lawyer decides whether to accept lower-confidence sources.